A deployment manifest for an airline crew-rostering tool has three blanks left for the Kubernetes package that connects Claude to internal tools: its name, its version and its fingerprint. The developer guessed `mcp-tunnel` as the name after seeing it in a command. For MCP tunnels in Claude Enterprise, that string is what follows `-n` in `helm list -n mcp-tunnel`, while the Helm chart itself is called `tunnel`. Release 3.0.0 of the tunnel stack, released December 15, 2026, shipped the chart with these values:

```text
Name:    tunnel
Version: 3.0.0
Digest:  sha256:0a37c8cdadc366611c92db24d0c13bb616484d036acf7454b1d275fe9d92aa17
```

The digest is the fingerprint that the manifest asks for. It belongs to the chart alone, as the proxy image and tunnel client image have separate digests. Verify the release before deploying it.